**Can manage**, chosen in the **Security posture** row of a custom role's **Admin permissions** tab, is the setting for delegating attestation in claude.ai. A member who gets it can attest on the Security posture page without becoming an Owner and without the power to turn the page off. Set up the custom role and assign it to a group on the Roles settings page (https://claude.ai/admin-settings/roles) under **Organization settings**. The member's role type must be **Custom**, and HIPAA-ready Enterprise plans do not offer the row.